**Seven addresses that must not accept a connection on TCP port 53**

`169.254.169.254` and `169.254.169.253` differ by one digit but belong to different providers: the first is Google Cloud's DNS and the second is Amazon VPC's DNS, which also has the IPv6 address `fd00:ec2::253`. `168.63.129.16` is Azure's DNS. `169.254.10.10` and `169.254.10.11` are LocalDNS on Azure Kubernetes Service (AKS), and `169.254.20.10` is NodeLocal DNSCache. A self-hosted Claude Managed Agents sandbox on Kubernetes in `closed` or `gateway` egress mode must be unable to reach these on TCP port 53, or its startup checks prevent it from starting.